# Questions and answers: does a Zoom write scope list the read APIs too?

In Zoom's classic OAuth model, a scope is a permission with a list of associated APIs, and many come in read and write pairs. The lists in the Zoom plugin for Claude (oauth skill, anthropics/knowledge-work-plugins) show that overlap within a pair varies by product.

**Is there a write scope that repeats its read scope?**
Yes. `chat_history_legal_hold:read:admin` lists legal hold matters and lists or downloads the files of a given matter. All three APIs reappear in `chat_history_legal_hold:write:admin`, alongside adding, updating and deleting matters.

**What about clips?**
The two sides share nothing. Listing, getting and downloading clips, listing comments and getting collaborators sit under `clips:read`. Under `clips:write` are single-file and multipart upload, initiating and completing the multipart upload, soft-deleting a clip, deleting a comment and removing a collaborator. Each admin variant adds one API to its base scope: `clips:read:admin` adds Transfer task status check, and `clips:write:admin` adds Transfer clips owner.

**And API Connectors, in the Conference Room Connector (CRC) group?**
These lists are also separate. Although `apiconnector:write:admin` is described as a view-and-manage scope, it names only create, update, delete and the private key update. Listing connectors, getting one and getting its private key are under `apiconnector:read:admin`.

**Does any API Connector scope hold both sets?**
`apiconnector:master` does, with all seven APIs, and it applies to a sub account's API Connector information.